Waiting a few minutes and retrying is the correct response to one particular failure in Enterprise Frontier Safeguards (EFS) onboarding on Amazon Bedrock. It shows up at the point where a company that serves Claude to its customers saves a customer's bucket and key on their project with `aws bedrock put-project-data-retention-storage`. If the approval from Anthropic is still on its way to AWS at that moment, AWS answers the call with a `ConflictException`.